Food-hall stall subleases are compared side by side in a vendor portal, but the merge prompt says nothing about layout. The developer trims introductions by hand and cannot tell a term the document omits from one the summary skipped.

The final prompt in Anthropic's Python meta-summarization example for the Claude API, which merges per-chunk summaries using Claude Opus 5.6 (`claude-opus-5-6`) by default, ends with explicit format rules:

```text
Provide the summary in bullet points nested within the XML header for each section. For example:

<parties involved>
- Sublessor: [Name]
// Add more details as needed
</parties involved>

If any information is not explicitly stated in the document, note it as "Not specified". Do not preamble.
```

Three instructions are at work. Bullets go inside an XML header for each section, information the document does not explicitly state is written as "Not specified", and "Do not preamble." asks for no introductory text.